A physician-scientist splits his weeks between clinic and bench. Before committing to a thorough planning exercise for his next research direction, he wants to know how much of his calendar to block.

The meta-framework (Skill 9) of the scientific-problem-selection skill, part of Anthropic's Bio-Research plugin, gives two estimates for its complete workflow through Skills 1-8. Done intensively, it takes 1 week of focused, full-time work. Distributed alongside other commitments, it takes 4-6 weeks. Either figure grows by 50% when iterations are included, meaning returns to earlier steps.

With clinic duties continuing, he would plan around the 4-6 week estimate and add half again for iterations. The framework's own argument for the cost is: "You'll invest time once to save years of potential missteps."